**Auditing who viewed and who answered Safety Cases**

*I'd like a record of both reads and responses on the Safety Cases API in Claude Models on Google Cloud (Anthropic managed). Will default logging give me that?*

Only in part, because the routes are split across two audit log types. Google Cloud records the respond route, `POST /v1/compliance/review/cases/{id}/respond`, in Admin Activity audit logs.

The read routes go to Data Access logs, and those are off by default. That group includes `GET /v1/compliance/review/cases`, `GET /v1/compliance/review/cases/{id}`, `GET /v1/compliance/review/notices` and `GET /v1/compliance/review/items/{id}`. Turn on Data Access logs to have those reads recorded.